An elevator service firm gives its technicians an assistant with 400 tools, most of them loaded on demand. One engineer proposes sending just the names of those tools, or sending the complete list on the first turn alone, since Claude doesn't see them up front anyway.

Neither shortcut fits the tool search tool on the Claude API, which the app uses with `claude-opus-5-6` through the Python SDK. The flag `defer_loading: true` governs what enters Claude's context window. It leaves the request itself unchanged: every tool's full definition, deferred or not, goes in the `tools` array on every request.

The API has two server-side uses for those definitions. It searches them when Claude looks for a tool, and it uses them to expand `tool_reference` blocks, the pointers to discovered tools, into complete definitions for Claude. The saving shows up in context usage.